**Remote compute in Claude Science**

Remote compute in Claude Science means machines such as HPC clusters and lab machines, used for GPU work and other large jobs. Connections made in the standalone Claude Science app don't move to Claude and must be set up again. Setup is available on Pro, Max and Ultra, and on Team and Enterprise where it's available if the admin allows it. A machine connects over HTTPS with remote control, the recommended method, or over SSH.